**Verifying the format of garbled Zoom video**

When captured frames look corrupted, a developer needs a way to confirm that the data has the expected format, YUV420 (I420). For raw video from the Zoom Windows Meeting SDK, the proposed method is to write out the raw YUV and play it back. The Zoom plugin's guide to raw video capture, in Anthropic's knowledge-work-plugins repository, names ffplay as the player for this test.